**The `experimental-ext-server-card` repository**

The GitHub repository `modelcontextprotocol/experimental-ext-server-card` holds the full specification of MCP Server Cards, the Model Context Protocol (MCP) extension for describing remote servers before a connection. SEP-2127 (Final, Extensions Track, created 2026-01-21) charters the extension but keeps the normative detail in this repository. Within it, the TypeScript file `schema.ts` is the single source of truth. Both the generated `schema.json` and the discovery mechanics in `docs/discovery.md` are derived from `schema.ts`.